An indie synthesizer maker is wiring its firmware agent to a code repository, an issue tracker's tool server, and that tracker's sign-in service, which hands out tokens from a second hostname. The developer needs to know which hosts to declare.

A self-hosted Claude Managed Agents server limits these connections to what you permit:

- MCP servers that you allow
- Git hosts that you allow, for the repositories that sessions use
- OAuth authorization servers that you list for workload authorization grants
- Token endpoints, only on hosts in `mcp.allowed_hostnames`

The last rule covers two cases: endpoints that refresh `mcp_oauth` vault credentials, and endpoints that a listed authorization server names. Listing an authorization server doesn't by itself permit its token endpoint. The tracker's second hostname has to be in `mcp.allowed_hostnames` before the server connects to it.